`r` followed by `Esc` on the **Recently blocked** tab of `/permissions`, in Claude Code's terminal interface, approves an action that the auto mode classifier blocked and applies that approval. What happens next depends on Claude's state when you opened `/permissions`. If Claude was idle, it continues and may retry the action. If it wasn't, wait until Claude finishes and send a message to let it retry. Should no retry follow, name the action in your next message.